CrowdStrike Falcon Fusion is a plugin in the Claude marketplace, listed at claude.com/marketplace/plugins/crowdstrike-falcon-fusion. It gives Claude skills for authoring, deploying and executing Falcon Fusion workflows. The listing names five things that the plugin includes: live action discovery, YAML authoring with schema validation, workflow import and release, execution monitoring, and lookup files for Falcon Next-Gen SIEM.